**Q: The answers I get about my research are bland, and I'm tired of re-explaining my project each time. Does Claude Academy cover this?**

It does. AIs tend to give generic answers unless they have context about your work, and the course AI Fluency for Scientists (beta) tackles that problem in the part titled "Give AI the context and goals it needs". It shows what an AI needs to know to be helpful and how to make that context persist between sessions. By the end of it, you have an AI that already knows your research, your methods and your goals, plus five experiments to try with it.